**My custom tools sit beside the browser toolset**

*Beginner question: I've defined three tools of my own plus the text editor tool, then added browser use. Is everything bundled into one tool charge?*

No, each one counts. The figure of about 6,600 input tokens for Claude's browser use tool applies to declaring `browser_toolset_20260801` with its default members, covering its member definitions and the tool use system prompt. The text editor tool and your three custom tools carry token costs of their own, as would the bash tool or the computer use tool if you added them. Budget them separately, then read the response's `usage` for the exact request total.